# True or false: five claims about Claude project tags and the Admin API

Each claim concerns the beta project tag endpoints of the Claude Admin API, which use the header `ce-project-tags-2026-10-09`. A project tag is a tag key paired with a value on a project.

**1. "Archiving a tag key strips it from projects."**
False. Archiving a key or a value modifies no project. Existing tags stay, and the API returns them as before.

**2. "A sync job fails when it resends an archived value that the project already has."**
False. Resending a project's current value succeeds every time and changes nothing, whether the key or the value is archived. What fails is setting an archived value on a project that doesn't have it.

**3. "An archived tag key allows removal only."**
True, as far as changes go. The API can take the key's value off a project, but it can neither assign a project a new value for the key nor add to the key's list.

**4. "An Admin API key obeys the same limits as people in claude.ai."**
False. People need edit access to set a project's tags, while a key with the project tag scopes works on projects throughout its organization, including private ones, apart from those that return a `404` error. The key can also remove the value of a tag key that is required on newly created projects, which people can only change. Nothing in the API identifies the required keys.

**5. "A `404` on the opening request means the run should stop."**
True. Code should start each run with `GET /project_tag_keys`, under `https://api.anthropic.com/v1/organizations/apps`, and halt if that request returns `404`.